Checking both a file's path and its new text in one hookify rule calls for more than a lone `pattern` line. The `/hookify` command's example, set to `event: file`, applies `regex_match` with `\.env$` to `file_path` and `contains` with `API_KEY` to `new_text`. Each check is a `field`, `operator` and `pattern` entry in the list that the hookify plugin calls `conditions`:

```yaml
conditions:
  - field: file_path
    operator: regex_match
    pattern: \.env$
  - field: new_text
    operator: contains
    pattern: API_KEY
```